**Q: Our `post-session` hook on a Claude Code self-hosted runner shells out to rsync. If the hook runs too long, is rsync left behind as an orphan?**

Normally it isn't. When the hook exceeds `--post-session-hook-timeout-sec` (60 seconds by default), the runner sends `SIGTERM` to the hook's whole process group, then `SIGKILL` two seconds later. A worker the hook forked, such as tar, rsync or git, terminates along with the wrapper shell.

One exception matters. The runner supervises the hook only until the hook's stdio closes. A worker that redirected its own output to a file and outlives the `SIGTERM` stage is beyond the runner's reach. Self-hosted environments, where these runners serve Claude Code cloud sessions, are in public beta on Team and Enterprise plans.